**Created a Managed Agents environment from Java. How do I read back its identifier, and what should it look like?**

Call `id()` on the object that the create call returns. In the Anthropic Java SDK, `client.beta().environments().create(...)` gives you an environment object, and `environment.id()` holds its ID:

```java
// environment = the result of client.beta().environments().create(...)
System.out.println("Environment ID: " + environment.id()); // env_...
```

Environment IDs in Claude Managed Agents begin with `env_`, so the prefix tells you that a value in a log or config entry refers to an environment. The ID is separate from the name, such as `"my-dev-env"`, that you pass to `.name(...)` on `EnvironmentCreateParams.builder()`.